Having read a full rundown of a construction claim, an associate general counsel at a property developer asks the practical question: what are her options now?

The `matter-briefing` skill in the litigation-legal plugin of Anthropic's claude-for-legal repository closes with a next-steps decision tree, a set of options built per the `## Outputs` section of the plugin's CLAUDE.md. The tree has five default branches:

- draft the X
- escalate
- get more facts
- watch and wait
- something else

The skill calls these "a starting point, not a lock-in" and tells Claude to customize the options to the briefing it just produced. The branches under her construction claim should therefore reflect that matter and need not repeat the defaults word for word. The choice stays with her. As the skill puts it, "The tree is the output; the lawyer picks."